A personal trainer whose income was climbing in 2025 feared being penalized for paying too little tax during the year. He wanted a minimum to aim for. The quarterly estimate example in the tax-season-organizer skill of Anthropic's Small Business plugin addresses this in a safe harbor note, which states how much to pay to avoid an underpayment penalty:

```
To avoid underpayment penalty: ensure total 2025 payments ≥ 100% of your 2024
tax (or 110% if 2024 AGI > USD 150,000). Ask your accountant for that figure.
```

By the note's rule, total 2025 payments should be at least 100% of 2024 tax. The level rises to 110% if 2024 AGI (adjusted gross income) was above USD 150,000. The test rests on the prior year's tax, which the example does not calculate, and the note sends the user to an accountant for that figure.